**Q: I'm new to this and a coworker mentioned the new Claude Projects beta on our Team plan. Do I have to open a separate chat for each piece of a job and juggle them myself?**

No. In the new Claude Projects, which Anthropic announced in beta for Team and Enterprise plans on November 30, 2026, you send Claude the related work in one conversation. Claude then splits that work into threads and runs the threads in parallel. It also tells you what needs your input. Anthropic's changelog illustrates this with Claude replying to a single launch request by starting three threads in a project.